**How the unified Claude experience consumes usage by task type**

The unified Claude experience, where chat and Claude Cowork share one conversation, handles both quick questions and longer multi-step tasks, and the two don't cost the same amount of plan usage. Longer tasks that search the web, run code, or create files generally consume more than a quick question. The experience runs on Pro, Max, and Ultra plans, plus Team and Enterprise plans that have **Chat and Cowork unified** turned on.